**Prompt review: a large system prompt for a help-desk assistant on Claude Sonnet 5**

The author reports two complaints: thinking blocks show up on easy questions, and some answers over-explain.

**Comment 1: thinking is expected here.** The request has no `thinking` field. On Claude Sonnet 4.6 that meant no thinking, but on Claude Sonnet 5 it means adaptive thinking, which is on by default. Passing `thinking: {type: "disabled"}` would remove thinking entirely, including on the multistep questions where the author wants it.

**Comment 2: steer the trigger instead.** Large or complex system prompts like this one can make Claude Sonnet 5 emit thinking blocks more often than you want. The triggering responds to instructions, so add:

```text
Thinking adds latency and should only be used when it will meaningfully improve answer quality, typically for problems that require multistep reasoning. When in doubt, respond directly.
```

Please measure performance before and after the edit.

**Comment 3: length follows the question.** Claude Sonnet 5 adjusts response length to task complexity. Simple lookups usually come back short, and open-ended analysis usually comes back long. This product depends on brief replies, so the prompt might need tuning. One instruction for lowering verbosity is:

```text
Provide concise, focused responses. Skip non-essential context, and keep examples minimal.
```

**Comment 4: replace the prohibition.** The draft says "Do not over-explain." For a specific habit of that kind, Claude Sonnet 5 tends to respond better to positive examples than to negative examples or to statements of what not to do. Paste in a sample question with a reply at the level of concision you want.